**The MEMORY.md index and its read limit in Claude Code**

MEMORY.md is the memory index file in Claude Code, and it has a read limit. Two consecutive releases changed how going over that limit is handled. Since Claude Code 2.1.210, a memory write that leaves the index over its read limit produces an explicit error instead of silent truncation. Claude Code 2.1.211 then changed the memory index over-limit warning to measure only loaded content, excluding frontmatter and HTML comments.